Whether a modernized module's output matches the legacy output is not left to Claude's opinion in the code-modernization plugin. The verdict of same or different comes from a script, and it lands in `analysis/$system/EQUIVALENCE.json`. The input is `analysis/$system/equivalence/cases.json`, which pairs old and new outputs produced from the same inputs where the legacy code can run. The `modernize-transform` command names the tool as `compare.py` and gives this invocation:

```
python3 "${CLAUDE_PLUGIN_ROOT}/scripts/compare.py" analysis/$system/equivalence/cases.json --out analysis/$system/EQUIVALENCE.json
```